Claude for Teachers lets educators control their own conversations: chats can be deleted from the dashboard at any time. A separate commitment covers a district that leaves Claude. In that case Anthropic returns the district's data if the district requests it and deletes its own copies within 30 days. The exception is data that the law requires Anthropic to retain.